`report.html` gets a last regeneration when an eval hill-climb on a Claude-powered app finishes, using either the full builder or the lite builder, as in the earlier rounds. It is the artifact that the user is pointed at for per-case detail. What it offers depends on the builder: the full viewer shows transcripts, while the lite version relies on trace files. In `/claude-api hillclimb`, this regeneration follows the final rewrite of `narrative.md`.